**`pfs` compared with the clean-header tables**

`pfs` is a reference table in the fraud-detection skill of Anthropic's anthropics/healthcare repository. Its raw file opens with a 10-row title/copyright preamble and has 32 positional columns. The skill ingests it with the options below, plus a `select` that projects the roughly 10 columns detectors use:

```
opts:{skip:10, all_varchar:true}
```

By contrast, `leie`, `article_x_*`, `lcd*` and `ncd_*` have a clean header in row 1 and load with plain `read_csv(header=true)`.